**Rejected although the main model could take it**

A 1920×1080 screenshot needs no resizing on a high-resolution-tier Claude model, yet a Messages request carrying it can still be refused. The check considers the limits of each model the request names, and a standard-tier model among them would have to shrink the screenshot to 1456×819. Whether an image counts as oversized therefore depends on tiers as much as on pixels. The refusal applies to image blocks that opted out of resizing with this field:

```json
"transformations": { "oversized_image": "error" }
```